A platform engineer is asked to prepare browser testing for his team's internal dashboard. The app needs configuration values and a login, so he wants to see which setup tools are on offer before he adds anything to Claude.

The Claude marketplace listing for Qlane, a connector that runs an app and tests it in a real browser, names these tools for projects, repositories and environments:

- Projects: `create_project`, `get_project`, `list_projects`, `resolve_project`
- Repositories: `list_source_repositories`
- Environments: `create_environment`, `get_environment`, `list_environments`
- Startup and access: `get_boot_check`, `request_environment_variables`, `request_test_credentials`

The last two names speak to his concern about configuration values and a login. These tools belong with the first stage that Qlane describes, which is setting up testing for a repository and checking that the app starts, all from a conversation.